A scope, in the Claude Tag admin settings at `claude.ai/admin-settings/claude-tag`, is the level a setting applies to: a Slack channel, a workspace, or the whole organization. Most admin settings work this way, though not all of them. Every scope has a page of its own, reached on the **Channels** tab under **Claude's access**.